**Troubleshooting: BioRender is missing from Claude Code**

*Symptom:* You want to search BioRender's scientific templates from Claude Code, but running `/mcp` doesn't seem to list the BioRender connector.

*Check where you are looking.* The BioRender connector belongs in the claude.ai section of the `/mcp` list. If that section doesn't show it, select **Show unused connectors**, which sits at the end of the section.

*Check that the connection exists in Claude.* Using BioRender in Claude Code starts with connecting BioRender in Claude. If you skipped that step, complete it before changing anything in Claude Code.

*Check the account.* Claude Code has to be signed in to the same Claude account in which BioRender was connected. Switch accounts with:

```
/login
```

*Restart.* After signing in with the right account, restart Claude Code, then run the check again:

```
/mcp
```

*Check BioRender access itself.* The integration is open to all BioRender users, provided the account is active, and the connection has to be authenticated by logging in with your BioRender credentials. Some workplaces add a prerequisite: an admin must turn BioRender on first. If yours is one of them, ask the admin to do so.

*Further reference.* BioRender's MCP Server Documentation has more detail on accessing the integration and describes its technical side.